**Q: I assumed the hidden setup text behind Claude Opus 5.6 in the Claude apps was a trade secret. A colleague says she's read it. Was it leaked?**

No leak was needed, because Anthropic publishes it. That text is the system prompt, meaning the standing instructions that a model receives for a conversation. The one that Claude Opus 5.6 uses on claude.ai and in the Claude apps appears in the Claude Platform release notes, under system prompts, at an address specific to this model:

```text
https://platform.claude.com/docs/en/release-notes/system-prompts/claude-opus-5-6
```

Keep the scope in mind as you read: the published prompt is the one for claude.ai and the Claude apps. For advice on writing your own prompts for `claude-opus-5-6`, the separate prompting guide for Claude Opus 5.6 is the place to look.